Beta status generally places a Claude API feature outside Anthropic's Business Associate Agreement (BAA), the agreement behind HIPAA readiness for protected health information (PHI). There is one exception: a beta feature that is explicitly listed as eligible in the feature eligibility table, found in Anthropic's API and data retention documentation. Flagged content and legal holds form another exclusion, and HIPAA readiness does not cover them.